**What's `accepted_risk` in a Security posture activity? Is the control on or off?**

The control is not in place. In an `org_security_control_attestation_updated` activity from the Compliance API Activity Feed, `status` holds the value of the attestation, the statement a person recorded about a security control. The value `accepted_risk`, whose name is Accepted risk, says two things together: the control is not in place, and the organization accepts the risk.

For example, these fields say that someone recorded an Accepted risk attestation for the `directory_sync_enabled` control:

```json
{
  "control": "directory_sync_enabled",
  "action": "attested",
  "status": "accepted_risk"
}
```

Read `control` to learn which recommended setting or practice the status applies to.